**Q: Our Claude Code self-hosted runner picks up the session, but Claude never replies to the first message. It can't be our proxy, since the session's other requests to api.anthropic.com all succeed. What else?**

Those successes don't clear the proxy. If your runners reach `api.anthropic.com` through one, it may well be the cause.

Anthropic sends a session its messages over one streaming response that stays open. A proxy that buffers that response, or ends it before passing anything on, keeps the first message from ever arriving, while the session's other requests still succeed. That is the pattern you're describing. Check how the proxy treats this request, which must pass through unbuffered and stay open:

```text
GET https://api.anthropic.com/v1/code/sessions/<session-id>/worker/events/stream
```

This applies to self-hosted environments, which are in public beta on Team and Enterprise plans.